**How to reach everyday tasks in the Zoom Video SDK for Web**

These steps follow the navigation guide in the video-sdk web skill of the Zoom plugin for Claude (anthropics/knowledge-work-plugins). The object called `client` is the SDK's `VideoClient`, and `stream` is its media `Stream`. The code shows which object owns each call and leaves out the handling of results.

1. Open the session on the client. `init(language, assets, options)` and `join(topic, token, name, pass)` both return the type `ExecutedResult`, as does `leave(end?)` at the other end of the session. Subscribe to events with `on(event, callback)` and unsubscribe with `off(event, callback)`.
2. Get the stream with `client.getMediaStream()` for camera, audio, video attachment and screen sharing.
3. Get a feature client for chat or recording.

```js
client.init(language, assets, options);
client.join(topic, token, name, pass);

const stream = client.getMediaStream();
stream.startVideo();                  // start your camera
stream.muteAudio();                   // mute audio
stream.attachVideo(userId, quality);  // attach video
stream.startShareScreen(canvas);      // start screen share

const chatClient = client.getChatClient();
chatClient.send(message);

const recordingClient = client.getRecordingClient();
recordingClient.startCloudRecording();
```

Displaying video needs some care, because the stream offers two pairs of methods. `attachVideo(userId, quality)` returns a `VideoPlayer`, and `detachVideo(userId, element?)` returns either one `VideoPlayer` or an array of them, so code that uses its result has to allow for both shapes. The other pair takes a canvas: `renderVideo(canvas, userId, ...)` and `stopRenderVideo(canvas, userId)`. The guide marks both canvas-based methods as deprecated.